USPS, UPS, FedEx and DHL are the four carriers named, along with the figure "40+ carriers", in the description of one shipping plugin for Claude. The stated aim is that a whole shipment, from start to finish, can be dealt with inside Claude. These claims come from the Claude marketplace listing for Shippo, the plugin that provides the carrier connections.